Noor's automation at a telecom company rewrites team-level Claude Code settings very often. One morning, reshuffling team priority fails with HTTP 400, and she starts looking for a cleanup option to delete old versions.

There is none. The Claude Code Managed Settings API (beta, Claude Enterprise organizations only) returned `settings_history_limit_exceeded` in `error.details.error_code`. The organization has reached its settings history limit, a cap on stored versions of its settings documents. Nothing in the API or claude.ai lowers the count, so Noor must contact support.

At this limit, creating or deleting group settings, creating or clearing the default settings, and reordering RBAC Groups are refused. Changing the `mode` through `POST /v1/organizations/claude_code/managed_settings/configuration` still works, unless the change would copy the organization settings into a new default.